**MCP Inspector**

The MCP Inspector is a browser-based tool built into the Python SDK for the Model Context Protocol (MCP). It lets a developer debug and test an MCP server in real time. The server does not have to be connected to a full application for this: the developer connects to it from the inspector's page in the browser and exercises its functionality there directly.